To decide how closely a trial is monitored, a protocol can tie monitoring intensity to risk level, following the FDA guidance titled "Oversight of Clinical Investigations — A Risk-Based Approach to Monitoring". The monitoring itself may be done on-site and/or centrally. Anthropic's clinical-trial-protocol skill, found in the `anthropics/life-sciences` GitHub repository, sets out this plan for Section 10.7 (Clinical Monitoring) of the protocols it has Claude draft.